**One listener for dozens of parts lookups**

A car dealership's developer sees an agent fan out across many helper agents, each needing prices from the parts database. She wonders where those requests will show up and how to reply.

They come to one place. In Claude Managed Agents (beta), tool calls and tool confirmations from a workflow run's threads (the helper conversations of an agent-written program) arrive on the session's primary stream, and `session_thread_id` names the thread. The reply passes the event's `id` as `custom_tool_use_id` for a custom tool result or `tool_use_id` for a confirmation. In the Python SDK:

```python
client.beta.sessions.events.send(
    session_id,
    events=[
        {
            "type": "user.custom_tool_result",
            "custom_tool_use_id": event.id,
            "content": [{"type": "text", "text": result}],
        },
    ],
)
```

Each tool result goes in its own request, because refusing one event makes the server refuse the entire request.